# Auditing an Agent's Tool List Before Adopting Claude Async Tools

A team wants to know which calls in its Claude API agent can become async, meaning that the application first returns a `tool_result` with `status: "running"` and sends the outcome later. The agent's model supports async tools. The team went through every kind of call that the agent makes.

| Call in the agent | Async possible? | Reason |
| --- | --- | --- |
| `run_tests`, a custom tool defined in the request | Yes | Custom tools that the request defines are the only eligible kind. |
| Bash tool | No | It is an Anthropic-schema client tool. |
| Text editor, memory, or computer use tool | No | These are also Anthropic-schema client tools. |
| A server tool | No | Server tool calls are excluded. |
| A tool of the MCP connector | No | MCP connector calls are excluded. |
| `wait`, the tool that Claude calls to wait for a result | No | The wait tool's own calls are excluded. |
| A custom tool invoked by code that Claude wrote | No | Calls made through programmatic tool calling are excluded. |
| A custom tool whose result has `tool_reference` blocks | No | Such a result must be one final first result. |

Two actions came out of the audit.

First, the agent starts its slow commands through the bash tool. Since those calls can't be async, the team will add a custom tool for the slow commands.

Second, the team can still use part of the `status` field everywhere that the application executes a tool. The first result of any such tool, including bash or the text editor, may carry `completed` (the call ended) or `failed` (it ended with an error). A call answered that way doesn't need the wait tool.